**Q: My MCP server already has a tools-changed event waiting when `subscriptions/listen` arrives. Can it send that event right away?**

Not before acknowledging. The Model Context Protocol (MCP) specification version 2026-07-28 says the server MUST send `notifications/subscriptions/acknowledged` as the first message of the subscription and MUST NOT send any notification on that subscription ahead of it. The acknowledgment carries the subscription's ID, which is the JSON-RPC `id` of the listen request, in `_meta` under `io.modelcontextprotocol/subscriptionId`.

On stdio, every subscription shares one channel, so the ordering rule applies per subscription ID rather than per channel. Messages that belong to other subscriptions MAY appear before this subscription's acknowledgment.